Kenji, a busy CTO at a logistics firm, has received the report on his support system's first scored run and asks his developer, "What exactly do you need from me?"

With the single agent loop kit (anthropics/single-agent-loop-kit), the answer is one question, placed in the Need part of the check-in that ends Step 1: Baseline. Its wording depends on whether the eval has coverage gaps, meaning chains of agents or types of break that no task covers.

Without gaps, the question is: "Make that change, on this eval? yes / the eval is missing something".

With gaps, it is: "Add these tasks first? add / go ahead without".

Kenji's report lists two uncovered chains, so he gets the second form. He can reply "add" to have those tasks baselined on the unchanged system, or "go ahead without" to proceed anyway.